Campaigns, insertion orders and line items in Display & Video 360 (DV360) can be built from within Claude, according to a plugin listing in the Claude marketplace on claude.com. The listing attributes the building of all three to Markifact's Display & Video 360 MCP and says changes are held until the user approves them. The plugin is titled Display & Video 360 by Markifact.